**Beginner here. I opened the streaming events URL for my Claude Managed Agents session and the request just never completes. Did I break something?**

Nothing is broken. `GET /v1/sessions/{id}/events/stream` is a Server-Sent Events (SSE) endpoint: the server pushes events to you in real time over one connection, and that connection is designed to stay open for a long time. The server also sends periodic heartbeats whose purpose is to keep the connection alive.

If what you wanted was a response that finishes straight away, drop the `/stream` suffix. `GET /v1/sessions/{id}/events` returns a paginated list of events immediately. For live delivery from Python, `client.beta.sessions.events.stream()` in the SDK reads the stream and deals with timeout and retry for you.